**Q: I'm new to Claude Code cloud sessions. We've restricted which sites they can reach. What can Claude do when it needs something from a blocked site?**

Claude Code 2.1.346 improved this case. When your network settings block a site in a cloud session, Claude now has two options. It can use an allowed official source for the same thing, or it can ask you to allow the site.

Both options work within your network settings. In the first, the alternative is an official source that is already allowed. In the second, the decision to open up the blocked site comes to you as a request from Claude.